**Q: Two of our automations edit the same Claude Tag Bundle's instructions. Can I make my write conditional on nothing having changed since I read it?**

No. No request in the Claude Tag API (beta, Claude Enterprise organizations only) takes a precondition. When two callers change the same setting or the same Bundle's instructions, timing decides the outcome:

- **One change after the other:** the last write wins. If the other automation saved an edit after your read, your write replaces that edit.
- **The other change happens while your request is running:** your request can return a `409` conflict error.

The `409` covers only overlapping requests, so it won't warn you about an edit that finished between your read and your write.